**Q: I assumed a terminal-based tool like Claude Code would have been hard for Classmethod's developers to pick up. Was onboarding a struggle?**

It was reported as the opposite. Classmethod, a Japanese cloud integrator, said of Claude Code, "It has a low learning curve as a CLI tool," where CLI means command-line interface. The company also noted that the tool integrated seamlessly with its existing development environments. Anthropic's customer story went further and described the learning curve as virtually zero, crediting the command-line design. That stronger description carries a condition: it applies to developers who were already comfortable with terminal workflows.